**Q: Ran the claude-api skill's `build-report.mjs` with `--check` after fixing my runner, and `report.html` looks exactly as before. Did the command fail?**

An unchanged report is expected. With `--check`, the full report builder runs only the trace lint and skips rendering. The lint tests whether your eval runner's trace writer emits transcripts in the format the viewer needs.

```bash
# $B is the path to build-report.mjs
node "$B" .claude/hillclimb/<flow>/ --check   # trace lint only
node "$B" .claude/hillclimb/<flow>/           # render report.html
```

Use the first form to test the trace format while you work on the writer. Once the traces are right, run the builder again without the flag to get an updated report.